**When to start audio in a Win32 Zoom Video SDK app**

Once a session has been joined, audio can safely be connected, according to the Windows Video SDK guide in the Zoom plugin of Anthropic's knowledge-work-plugins repository. Starting audio takes two calls: one fetches the SDK's audio helper, an `IZoomVideoSDKAudioHelper*`, from the manager object, and the other calls `startAudio()` on it. Both run only if the `m_pManager` pointer is non-null:

```cpp
if (m_pManager) {
    IZoomVideoSDKAudioHelper* audioHelper = m_pManager->GetSDK()->getAudioHelper();
    audioHelper->startAudio();
}
```

The guide puts this block in the delegate's session-join callback, `CustomZoomDelegate::onSessionJoin()`.